Enterprise Frontier Safeguards (EFS) reaches a company's Claude requests through a software vendor when two things line up: Anthropic approved the application that the company made from the vendor's link, and the vendor supports EFS. The feature is in beta. Approval obtained this way is limited to the company's internal use, and confirming that limit is part of filling in the application in Anthropic's Verification Portal.